**I've built function-calling integrations before. How deep does the tool use material go in Claude Academy's Amazon Bedrock course? Just one toy function?**

It goes well past one function. The "Tool use" part of "Claude with Amazon Bedrock" first covers the core mechanics: tool functions, JSON Schema for tools, handling tool use responses, running tool functions, sending tool results and multi-turn conversations with tools. It then continues with adding multiple tools, batch tool use, structured data with tools, flexible tool extraction and the text editor tool. With your background, that second group of five lessons is the likeliest to hold new material. An introductory lesson, "Introducing tool use", opens the part, and a quiz ends it.